PR Review Toolkit, the six-agent pull request review plugin in the Claude plugin marketplace, showed an install count of 114,856 on its claude.com listing page. The same listing included an install option and a "View source" link for the plugin source.